`CMA_LIMITS__MODEL_CALL_TIMEOUT`, or `limits.model_call_timeout`, bounds one model call on a self-hosted Claude Managed Agents server. Retries count against the same period, which is `20m` by default, and the server cancels the call when the time runs out. A related setting, `limits.stream_idle_timeout` (`CMA_LIMITS__STREAM_IDLE_TIMEOUT`, default `5m`), measures silence instead of total duration. When a model call's response delivers nothing for that long, the server gives up that attempt.